**Queue the output until Claude has replied**

Picture a worker thread that appends a `user` message the instant a build produces output, even though the previous result for that call went out in a request that hasn't returned. The two results would then sit together with no response from Claude between them, since the Claude Messages API merges adjacent `user` messages. Queue the output instead, and send it in the message that follows the pending response. This is the async tools rule for late results, the extra `tool_result` blocks sent after a first `status: "running"` answer.